**Q: Sub-agents under openshell-policy: can each one get its own tighter network policy?**

Not within one session. In the openshell-policy reference in anthropics/claude-quickstarts, which runs each Claude Managed Agents session's tools in an NVIDIA OpenShell sandbox, sub-agents share their session's sandbox, token and policy. A sub-agent therefore works under the same network rules as the rest of its session. To separate trust levels, the architecture document says to give them different sessions and different profiles, a profile being the configuration for a kind of agent. If one piece of work should have less access than another, run it as its own session under its own profile.